**What credential should our CI job use to manage tunnels?**

*I assumed the most privileged key we have, the Admin API key, opens everything on Claude Platform.*

Not here. Admin API keys are not accepted by any MCP tunnels endpoint. The Tunnels REST API at `/v1/tunnels` requires an access token obtained through Workload Identity Federation (WIF), and that token must carry the `workspace:manage_tunnels` scope.

Have the job obtain the token through WIF, then send it as a bearer token:

```http
Authorization: Bearer <token>
```

The `anthropic-version: 2026-10-21` and `anthropic-beta: mcp-tunnels-2026-06-22` headers are required alongside it. This holds for MCP tunnels on Claude Platform, which are in research preview. A tunnel in Claude Enterprise has separate tunnel credentials.